**My new root CA is ready. Do I roll out the fresh server certificate to our Claude Enterprise MCP tunnel first, or register the CA first?**

Register first. When you supplied the server certificate and are replacing its certificate authority (CA), add the new CA to the tunnel before you deploy any certificate that it signed. That step is done with an Owner, meaning someone with the Owner or Primary Owner role.

After the CA is added, renew your server certificate from the new CA and deploy it on every install of the tunnel. Check the renewed certificate with the new `ca.crt`, the certificate of the CA you just created. The old CA stays unrevoked for now, until the old certificate is out of service and a tool-call test passes.